**Q: I'm new to hooks. How do I point a Claude Code hook at my script without worrying about which folder is current when it fires?**

Use a path placeholder. Claude Code offers three, and they let a hook reference a script relative to the project or plugin root, whatever the working directory happens to be when the hook runs:

- `${CLAUDE_PROJECT_DIR}` is the directory the session started in.
- `${CLAUDE_PLUGIN_ROOT}` is a plugin's installation directory.
- `${CLAUDE_PLUGIN_DATA}` is a plugin's persistent data directory.

A project script would be referenced as `${CLAUDE_PROJECT_DIR}/.claude/hooks/check-style.sh`, for example, and a script shipped inside a plugin as `${CLAUDE_PLUGIN_ROOT}/scripts/format.sh`. Exec form is the preferred way to write a hook with a placeholder. If you use shell form, put each placeholder in double quotes.